After hundreds of trial runs of a trivia-writing agent, a developer wipes the test machine and assumes the conversations went with it. The agent's tools ran locally, so it seemed natural that nothing else was kept.

Wiping the host does not remove the transcripts. In Claude Managed Agents (beta, header `managed-agents-2026-04-01`), sessions are stateful resources, and their transcripts persist until you delete them. Clearing out the trial conversations means deleting them as a separate step.

The data-handling status says the same thing. Managed Agents, including memory stores in self-hosted sandboxes (notes that your worker process downloads and syncs), is not eligible for zero data retention (ZDR). There is one exception: self-hosted Managed Agents under Legacy ZDR. The status applies to the `/v1/agents`, `/v1/sessions` and `/v1/environments` endpoints.